A systems administrator has a settings file that already contains other entries. He needs to save a new bot credential there and worries that the existing lines will be overwritten.

The `/telegram:configure` skill, in the Telegram plugin from Anthropic's claude-plugins-official repository, tells Claude to preserve them. When he runs `/telegram:configure <token>`, the instructions are:

1. Treat the argument as the token and trim whitespace.
2. Run `mkdir -p` on the state directory, which defaults to `~/.claude/channels/telegram`.
3. Read any existing `.env`, add or update the `TELEGRAM_BOT_TOKEN=` line, keep the other keys, and write the value without quotes.
4. Run `chmod 600` on `.env`, because the token is a credential.
5. Confirm, then show the same status report that the command gives with no arguments, so that he sees where the setup stands.